**What is the BlackRock Advisor Center plugin in the Claude marketplace? I saw the name but can't tell what it covers.**

BlackRock Advisor Center is a plugin listed in the Claude marketplace that provides BlackRock Advisor Center 360° skills. According to its listing, those skills cover seven areas: AC360 capability routing, guided benchmark selection, guided portfolio building, portfolio observations and opportunities, wealth projections, portfolio review, and capital gains and tax analysis. The skills do their work using Advisor Center MCP tools. Requests that the plugin handles include creating a portfolio from a statement, comparing a portfolio to a model or index, and explaining why a fund is flagged.